**How to find OAuth help in the Zoom plugin for Claude**

The partner-built Zoom plugin, published in the `partner-built/zoom-plugin` directory of Anthropic's knowledge-work-plugins GitHub repository, handles OAuth questions in several places. The right place depends on the task.

**Choosing an auth design.** Run the `/setup-zoom-oauth` slash workflow. It is implemented as a skill under `skills/`, and it helps choose the auth model, scopes and redirect flow for a Zoom app.

**Giving Claude access to the bundled MCP servers.** The plugin defines its Zoom MCP connectors in `.mcp.json`. Before using them, export bearer tokens for the Zoom surfaces that Claude should use:

```bash
export ZOOM_MCP_ACCESS_TOKEN="your_zoom_user_oauth_access_token"
export ZOOM_DOCS_MCP_ACCESS_TOKEN="your_zoom_docs_mcp_access_token"
export ZOOM_WHITEBOARD_MCP_ACCESS_TOKEN="your_zoom_user_oauth_access_token"
```

**Implementing token refresh.** The OAuth skill has a token-refresh example at `skills/oauth/examples/token-refresh.md`, but it is a list of pointers and supplies no implementation. Follow its references instead:

1. Read the skill's concept page on OAuth flows, which the example links as `../concepts/oauth-flows.md`.
2. Look for implementation details in the four GitHub repositories that the example names as official Zoom samples: `zoom/user-level-oauth-starter`, `zoom/server-to-server-oauth-starter-api`, `zoom/server-to-server-oauth-token` and `zoom/oauth-sample-app`.

The example does not say which of the four samples suits which kind of app; it gives only their addresses.

**Fixing an integration that is already failing.** The `/debug-zoom` workflow exists to triage a broken Zoom integration. For a project that is still an idea, `/start` routes it to the right product and build path.